**Key revocation under EFS: ours to control, or theirs?**

I had been assuming that, as the platform operator, we keep the final say over any key in Enterprise Frontier Safeguards (EFS), even one that a customer supplies alongside their own bucket.

**Answer:** Control follows possession. In EFS, whoever holds the key can revoke it, and the revocation covers the traffic that uses that key. If the customer holds the key, the customer can revoke it for their traffic. If your platform holds the key, you can revoke it for the traffic that uses it. A customer who needs that ability is one of the cases for giving them their own bucket and key. Once a workspace uses their bucket, they should still plan to keep the bucket, any key, and Anthropic's access to both.